A lawyer's work might be a chat or research question, a matter that spans several files and apps, or hours inside Word, Excel, PowerPoint and Outlook. Anthropic matches a product to each in its guide "Claude for the legal industry": chat and research go to Claude, work at the level of a matter across files and apps goes to Claude Cowork, and work in those four Microsoft applications goes to Claude for Microsoft 365.